**The `@mcp.tool` decorator**

`@mcp.tool(name="...", description="...")` defines a tool in version 1 of the Model Context Protocol (MCP) Python SDK. It sits directly above a Python function, where `mcp` is the `FastMCP` server object, and it registers the tool automatically. The SDK generates the schema that Claude needs.

```python
from mcp.server.fastmcp import FastMCP
from pydantic import Field

mcp = FastMCP("DocumentMCP", log_level="ERROR")

@mcp.tool(
    name="add_ints",
    description="Add two integers together",
)
def tool_fn(
    a=Field(description="First number to add"),
    b=Field(description="Second number to add"),
) -> int:
    return a + b
```